**Managing only some of a Claude Tag channel's settings in Terraform**

*Question: Can Terraform own just `instructions` for a Slack channel while admins handle everything else by hand?*

That split won't hold. A Claude Tag resource in Anthropic's Terraform provider declares the complete settings of one Slack channel or workspace, and Terraform clears a setting that you leave out. The one exception is a channel's reply mode, which isn't cleared when omitted.

Once a setting is cleared, an inherited value applies. In a channel, that can be the workspace's value. If your block lists `instructions` but omits `enabled`, the channel's stored `enabled` value is cleared and the inherited one decides whether Claude is on. Write out every setting you want to keep. These resources use the beta Claude Tag API, available to Claude Enterprise organizations only.